**Q: I assumed archiving a Claude Managed Agents memory store on Bedrock would give back an empty body. What type should I parse the response as?**

The body isn't empty. The beta Archive a Memory Store endpoint on Amazon Bedrock, `POST /anthropic/v1/memory_stores/{memory_store_id}/archive`, returns a `BetaManagedAgentsBedrockMemoryStore` object. That object represents the memory store itself, meaning the named container for agent memories that gets attached to a session via `resources[]`. In the example 200 response it has `"type": "memory_store"` together with fields such as `id`, `name` and `updated_at`. You receive the same kind of object if the store was already archived, in which case it comes back unchanged. Keep in mind that archiving can't be undone.